Twelve people share a Linux server that Sofia administers, and three of them now use Claude Desktop with it over SSH. She asks which port Desktop's background program opens, and whether one colleague could connect to another's copy.

The helper that Claude Desktop installs on a remote machine listens on no network port. Desktop reaches it through the user's SSH connection, over a Unix socket named `rpc.sock` under `~/.claude/remote/run/`. On a Linux or macOS machine, the socket has mode 600 and its folder has mode 700, so other users can't connect to it. Root is the exception.

One caveat belongs in Sofia's notes: the statement about ports covers only the helper. Claude Code, and the programs that Claude Code starts, can listen on network ports.